A marketing agency bills each client for the Claude work done on its account. Its operations developer notices that plenty of copywriting happens in one-off chats that never entered a claude.ai project, and he must decide which report to build the invoices on.

The Usage and Cost Analytics API offers two options. A report with chat and session tags counts labeled chats, Claude Code sessions and Cowork sessions along with projects. It suits two jobs: charging costs back to departments or clients when some of their work isn't in a project, and finding out who has usage that isn't assigned to a department. The agency's case is the first, so he groups by `tags.claude_apps[cost_code]`, substituting the agency's own tag key. If he wanted to count only project tags, a report by project tag would be the right choice. Reports with chat and session tags are in beta for eligible Claude Enterprise organizations.